**My Claude API federation rule checks `audience` and `tid`. That restricts access to my Azure app, right?**

It does not. Any identity in your Microsoft Entra tenant can request a token for the app registration that represents the Claude API audience, so `audience` plus the tenant ID claim `tid` cannot single out a workload. In Workload Identity Federation, a federation rule with no `oid` (or `azp`/`appid`) match authorizes every managed identity and service principal in the tenant. The same is true of a rule using a wildcard or partial-GUID `subject_prefix`. Add a match that identifies the caller, such as `claims.oid` set to the managed identity's full object ID.